**Paid-tier moves, ToS conflicts and SLA effects**

Suppose a feature was advertised as "included" and the launch puts it behind a paid tier. That is one of three recurring ways a release collides with a commitment to customers. Another is adding a dependency that affects service level agreement (SLA) obligations, and the third is shipping functionality that runs against a restriction in the company's own Terms of Service. Anthropic's Product Counsel plugin (product-legal) records all three as common findings under contractual commitments, the opening category of its Eight-Category Launch Review Framework.